Three kinds of email address appear on a bakery chain's staff list: `example.com`, `eu.example.com`, and personal `gmail.com` accounts. The developer of its onboarding tracker wants device enrollments for everyone, yet sees them only for the first group.

The Compliance API Activity Feed on Claude Platform records account-level activities, such as `trusted_device_enrolled`, only for members on domains that the parent organization has verified. Verification happens in the **Verify your domain(s)** step of single sign-on (SSO) setup.

Each subdomain counts separately, so verifying `example.com` did not cover `eu.example.com`, which needs its own verification. Recording starts at verification, and earlier activity is not backfilled. Members on a domain that the chain cannot verify, such as `gmail.com`, get no such records. If the parent organization requires SSO, a newly verified domain requires it too, for the same products.